Tomás is a blind developer who works in the terminal by ear. In Claude Code he used to lose track of which option was highlighted in a form, and he worried about firing the wrong command from a half-typed name.

Screen reader mode addresses both problems, and Claude Code 2.1.345 (December 10, 2026) improved it. MCP questions and forms, tabs and `/diff` now say what's selected. Ctrl+C clears the text field in prompts. Up and Down move through the `/` and `@` suggestions. Enter runs a command only if the user arrows to it or types its full name. In screen reader mode, Tomás can type `/`, press Down until he reaches the command he wants, and press Enter. A partial name alone won't run a command.